**Q: I'm following the RAG example from the Claude Cookbook. Do I have to pass my API key when I create the Python client? It seems redundant if it's already in my environment.**

No, you can drop that argument. The Claude Cookbook's retrieval augmented generation (RAG) guide, published July 2, 2024, builds its client with the Anthropic Python SDK like this:

```python
import os
import anthropic

client = anthropic.Anthropic(
    api_key=os.getenv("ANTHROPIC_API_KEY"),
)
```

That `api_key` line only spells out the default. The client reads the `ANTHROPIC_API_KEY` environment variable on its own, so once the variable is set, this shorter form does the same thing:

```python
client = anthropic.Anthropic()
```

The guide sets the variable beforehand with `os.environ["ANTHROPIC_API_KEY"] = "ANTHROPIC KEY HERE"`, where you substitute your real key.